OpenShell `0.1.x` is the release line that the NVIDIA OpenShell quickstart for Claude Managed Agents requires. If `openshell --version` already prints `0.1.x`, installation can be skipped. A `0.0.x` release has a different CLI and will not work. Otherwise, after the user agrees to the installation, this command installs version 0.1.2:

```sh
curl -LsSf https://raw.githubusercontent.com/NVIDIA/OpenShell/v0.1.2/install.sh | OPENSHELL_VERSION=v0.1.2 sh
```